**Computer use tool**

The computer use tool gives Claude a way to operate a desktop environment through the Claude API. It covers taking screenshots and controlling the mouse and keyboard. Computer use is classed as an Anthropic-schema client tool: Anthropic publishes the schema and trains Claude on it, while your application carries out each requested action and reports back with a `tool_result` block.